Kavita edits a quarterly magazine, and each issue's jobs in Zoho Projects are sorted into groups such as writing, photography and layout. For the next issue she needs to see the groups that already exist, add a new one and change another, and she would like Claude's help.

Her team keeps those groups as task lists, and the Zoho Projects plugin for Claude manages task lists with six MCP tools (named operations on Zoho Projects data). Three are for retrieval: `getTaskListsByPortal` works by portal, `getAllProjectTaskLists` is named for all of a project's task lists, and `getTaskListDetails` is for details. Two are for creation, `createTaskList` and `createDefaultTasklist`. The sixth, `updateTaskList`, matches the change she has in mind.

One spelling is easy to miss: `createDefaultTasklist` has a lowercase "l" in "list", while the other five names write "TaskList" with a capital.